The Unify plugin's listing in the Claude marketplace suggests two prompts to try once Unify is connected to Claude. The first concerns prospecting: "Find champions from my customer accounts who recently started new roles, get their verified emails and mobile numbers, and draft a sequence." The second concerns reporting: "Show me the breakdown of tasks completed by reps over the last 30 days."